With the quarter's budget already committed, a controller at a logistics company decides to turn down an analyst's ask for more spending room. The ask is still waiting for an answer. In the Claude API's beta organization endpoints, Deny Spend Limit Increase Request denies a pending spend limit increase request:

```
POST /v1/organizations/spend_limit_increase_requests/{spend_limit_increase_request_id}/deny
```

The method is `POST`, and the path carries the request's ID followed by `/deny`. It mirrors the approve endpoint, which ends in `/approve` and likewise applies to pending requests. If the controller doesn't have the ID at hand, `GET /v1/organizations/spend_limit_increase_requests` lists the requests, most recent first. A deny call to this API counts as a `decision` resolution.